The owner of a neighborhood café, Dmitri, wants a short ad made of three clips, all at the same window table. How does he tell the video generator to keep the place unchanged from cut to cut?

The QuickDesign skill's narrative-arc reference, part of the anthropics/claude-plugins-community repository, uses a setting pin for this. It is a fixed phrase placed at the end of each segment's prompt:

```
"in the same exact setting throughout — <scene tokens>"
```

The `<scene tokens>` placeholder is replaced with specific words that describe the scene, which for Dmitri would be the details of his window table. The pin handles location continuity across the segments of a multi-segment video. Other elements do other jobs: the reference image locks identity, wardrobe, location aesthetic and lighting feel, while the action line names what happens in each segment.